**`Sandboxed commands can't write through your symlinked home folder`**

`Sandboxed commands can't write through your symlinked home folder` is a warning that the Claude Code CLI shows on v2.1.341 or later. It concerns setups where the path to the home directory passes through a symlink. In that case, commands running in the Bash sandbox can't write to `~/` paths even though `allowWrite`, `permissions.additionalDirectories`, or an `Edit` rule allows them. Running `/status` in a CLI session lists the paths that are affected.